Kenji's nightly script archives every revision of a skill. He tried sending `page=2` and `page=3` to walk through the results, and stopped the loop whenever a response looked short, but he cannot tell whether he has collected everything.

The Claude API's List Skill Versions endpoint (beta reference, `GET /v1/skills/{skill_id}/versions`) pages with tokens. Each response carries a `next_page` value, and the optional `page` query parameter expects that token from the previous response:

```bash
curl "https://api.anthropic.com/v1/skills/$SKILL_ID/versions?page=$NEXT_PAGE" \
    -H 'anthropic-version: 2026-10-21' \
    -H "Authorization: Bearer $ANTHROPIC_API_KEY"
```

Kenji's first request leaves `page` out. After each response, the script copies `next_page` into `$NEXT_PAGE` and calls again. The loop ends when `next_page` is `null`, which signals that no more results are available.